**The assistant message that precedes a `tool_result`**

In the Claude API, the assistant message that contains a tool call has to go back whole in the request that returns the tool's result. When thinking is in use, whole means that every `thinking` block and every `redacted_thinking` block is present and keeps its original position. Claude is picking up the same response where it stopped, and the reasoning behind the call is part of that response. This holds for models that support thinking with tool use, Claude Fable 5.2 among them. Applications that use the tool runner have the blocks returned for them.